**Which Claude Code setting wins when files disagree**

User settings in `~/.claude/settings.json` rank lowest in Claude Code. Project settings in `.claude/settings.json` outrank them, local settings in `.claude/settings.local.json` outrank those, and anything given through `--settings` ranks higher still. Managed policy sits at the top. List values are mostly an exception: entries in a list like `permissions.allow` combine across the files. This order of precedence is known as the settings layers.